# Briefing: what a user sees before QuickDesign credits are spent

**Subject.** The QuickDesign skill, published as the quickdesign plugin in anthropics/claude-plugins-community, sets two points of contact with the user before Claude generates a scripted Seedance 2.0 video.

**The opening question.** Given a paragraph of speech-style text, Claude is to ask a single time whether the character should speak it, with audio on and dialogue matched, or whether it serves as direction only. Regeneration requests with obvious intent do not get this question.

**The plan summary.** The skill tells Claude to always show the duration and cost math: word count, total seconds, number of segments (separately generated clips), and seconds and credits for each. Its template, in which "cr" means credits, reads:

> "Script: 47 words → ~24s total speech → 2 segments. Seg 1: 24 words / 12s (480cr). Seg 2: 23 words / 12s (480cr). Total Seedance: 960cr. OK to proceed, or want to adjust duration / pacing?"

**Where the numbers come from.** Scripts needing more than 15 seconds of speech are sized with `total_seconds = ceil(total_words / 2)` and `segment_count = ceil(total_seconds / 15)`, so 47 words give 24 seconds and two segments. The words are divided at sentence or beat boundaries, never in the middle of a sentence, and each segment receives its own tight duration.

**What the user can change.** Overrides such as `"do it as 3 shorter segments"` or `"pad each to 15s"` are possible before any credit is spent.

**What is at stake.** By the skill's figures, rounding an 11s segment up to 15s adds 160 credits, and a 3-segment ad at 15s per segment costs about 360 credits more per video than one averaging 12s.